Instead of "wrestling with natural-language prompts," a user facing a complex legal task can let a Harvey agent lead: it requests input proactively, follows up with questions, does the heavy work in the background and shows intermediate work product for review. Harvey offers these end-to-end interactive journeys in its Workflows product, which Anthropic's case study singles out as a good fit for the instruction-following capabilities of Claude models.